Kenji's build is a plain status display: a small screen that shows when a Claude session is waiting for approval. It has no use for files. He wonders what his firmware must do if someone drags a folder onto the Claude desktop app's pairing window while his display is connected.

Under the Hardware Buddy BLE protocol, described in REFERENCE.md of anthropics/claude-desktop-buddy, he only has to stay silent. Dropping a folder on the Hardware Buddy window starts a folder push, and the desktop's first message is a `char_begin` command:

```
{"cmd":"char_begin","name":"bufo","total":184320}
```

A device that wants the files replies with `{"ack":"char_begin","ok":true}`. A device that doesn't want pushed files simply doesn't send that ack. The desktop app times out after a few seconds and tells the user that the push failed. Kenji can therefore leave the file-receiving code out of his firmware.